# Questions and Answers: Using the Zoom Plugin's probe-sdk Skill

These answers concern the `probe-sdk` skill, the Zoom Probe SDK reference in the partner-built Zoom plugin for Claude, which is published in Anthropic's knowledge-work-plugins repository.

**Can a user invoke the skill directly?**
Its frontmatter sets `user-invocable: false`. The skill is intended for use once a request has been routed to a preflight workflow.

**What kind of testing calls for it?**
The description names browser compatibility, media permissions, audio or video diagnostics, and network readiness, all tested before users join.

**Which projects does the skill have in mind?**
It lists four high-level scenarios. One is browser capability gating for advanced media features. Another is a device certification flow for kiosks or controlled endpoint environments. A third is a support workflow that captures a structured report to help troubleshoot a customer's problem. The remaining one is a diagnostics page shown before the Meeting SDK join action.

**What if the request is really about something else?**
A routing guardrail in the skill directs Claude elsewhere. Embedded meeting flows go to the `meeting-sdk` skill, and custom real-time session UX goes to the `video-sdk` skill. Backend orchestration of events or APIs is handled by chaining with `rivet-sdk`, `oauth` and `rest-api`.

**Is there a quick checklist for debugging?**
Yes. `RUNBOOK.md` is a 5-minute preflight and debugging checklist.

**Where are environment variables documented?**
Optional `.env` keys, and how to source values for them, are described in `references/environment-variables.md`.